Fitness-tracker exports pile up at a running-coach startup, and its developer wants an assistant to run parsing code against sample files. She has defined what the assistant is, but not where its commands execute, and she would rather not set up a machine for it.

Claude Managed Agents, in beta, answers this with an environment, which defines the sandbox where the agent runs. A `cloud` environment uses an Anthropic-managed sandbox. With the Python SDK:

```python
from anthropic import Anthropic

client = Anthropic()

environment = client.beta.environments.create(
    name="parsing-env",
    config={
        "type": "cloud",
        "networking": {"type": "limited", "allow_package_managers": True},
    },
)

print(f"Environment ID: {environment.id}")
```

The returned `environment.id` is what a session uses to select this sandbox. The networking block shown lets sandbox code reach public package registries and code hosts. Teams that prefer to run tools on their own infrastructure have a second option, a self-hosted sandbox, instead of the cloud type.